**What values can `status` have on a `tool_result`?**

Claude Messages API. And which one leaves the call open?

There are three, and `running` is the one that leaves it open:

| `status` | State of the call |
| --- | --- |
| `running` | In progress, and it accepts more results |
| `completed` | Ended |
| `failed` | Ended with an error |

Only `running`, sent as a call's first result, makes that call async, meaning that your application delivers the outcome in a later `tool_result`. A request containing such a result needs the wait tool (`wait_20261101`) in `tools` and a model that supports async tools, which is Claude Opus 4.8 or newer. In batch processing, a `tool_result` block can't have a `status` field at all.